The general counsel of a small software firm wants a yes-or-no answer. Her team links a library under the LGPL into its product, and she wonders whether that linking pulls obligations onto their own code.

The oss-review skill (`/ip-legal:oss-review`) in the ip-legal plugin of Anthropic's claude-for-legal repository treats this as a contested question. When the copyleft-trigger analysis, meaning the question of whether a copyleft license's obligations actually apply, turns on such a point, the skill tells Claude to flag it for attorney review and to surface the factors cutting both ways.

It names three contested questions: AGPL's "interacts over a network," GPL-3.0's "conveying," and the scope of LGPL linking. Her case is the third, so the memo lays out the considerations on each side and leaves the call to her.